**An AI course for life scientists who are new to AI**

Life scientists who have never used AI can still find a course built for them, whether they work at the bench, in computational research or in a clinical setting. Claude Academy offers it under the name "AI Fluency for Scientists (beta)". Its stated audience is working scientists in the life sciences, and prior experience with AI is not a requirement.